The message queue in Claude Desktop's Code tab arrived in v1.46388.1 on 2026-09-04. It applied to messages sent while your 5-hour usage limit was reached. Instead of failing, those messages waited above the composer, the box where you type. While a message waited there, you could edit it, cancel it, or send it when you were ready.